A self-hosted Agent Proxy for Claude Code that has only its default settings won't start. The cause is the default listen address, `:8080`, which opens the port on every interface. TLS is mandatory for any listener that isn't on a loopback IP address, and the defaults configure no TLS. Running without TLS is possible only when the address is a loopback IP address, which is chosen through `SELF_HOSTED_AGENT_PROXY_LISTEN_ADDR`.

```bash
# A loopback IP address, the one case that doesn't need TLS
export SELF_HOSTED_AGENT_PROXY_LISTEN_ADDR=127.0.0.1:8080
```